A client asks her adviser, Lucía, why a research report bothers to value one company three separate ways. The valuation-methodologies reference of the initiating-coverage skill, in the equity-research plugin of Anthropic's anthropics/financial-services repository, concludes that using all three methods provides a robust framework for determining fair value, and it assigns each a distinct role.

Discounted cash flow (DCF) provides intrinsic value based on fundamentals. Trading comps, which compare similar public companies, reflect current market valuation. Precedent transactions, which draw on prices paid in past deals, indicate M&A value and the control premium. In the reference's words, "The key is to understand the assumptions driving each method and to present a well-reasoned valuation range that considers multiple scenarios and methodologies." Lucía can show her client which question each method answers and which assumptions lie behind the range.